**Case study: trying a new system prompt on a single run**

A team runs a coding assistant on Claude Managed Agents (beta) from a Java backend. Its agent was created once, with these settings:

```java
var agent = client.beta().agents().create(AgentCreateParams.builder()
    .name("Coding Assistant")
    .model(BetaManagedAgentsModel.of("claude-opus-5-6"))
    .system("You are a helpful coding assistant.")
    .build());
```

The model and the system prompt sit on the agent object, and tools are configured there too, through `.addTool(...)`. Sessions, the individual runs, use that configuration by referring to the agent.

A developer wants to see how a stricter prompt performs on one task. Three routes were on the table.

*Update the agent.* Creating and updating are control-plane work. In the recommended split, the Anthropic `ant` CLI owns the control plane, while application code owns the data plane, which means sessions started with the stored agent ID. An update suits a prompt that the team has decided to adopt.

*Create a second agent from the handler.* This was rejected, because agents are persistent and creation is meant to stay out of the request path.

*Override for one session.* When starting the session, pass `agent` in the `agent_with_overrides` form. It can replace the model, the system prompt or the tools, and the replacement applies to that session only.

The team chose the override, since the experiment then stayed in the data plane that its own code already handles. The developer had only seen the wire name `agent_with_overrides`, so she looked up the Java binding in the SDK repository rather than deriving a class name from it.